"Our institutional knowledge, our spoken knowledge, is inside of Otter," said Richard Tasker of Otter. Two activities stand behind that statement in Anthropic's Claude Platform case study: the ongoing capture of context across teams, and the syncing of insights from conversations, in real time, to key business systems. On that basis the study calls Otter's AI Meeting Assistant a living knowledge hub for all of an organization's meetings.